On his first day building a tutoring app, Kenji needs a credential to start calling Claude. Searching around, he lands on a URL containing `/v1/organizations/api_keys/` and begins writing a request to it, hoping it will hand him a key.

He has the wrong tool. `GET /v1/organizations/api_keys/{api_key_id}` is the Retrieve API Key endpoint of Anthropic's Admin API. It is intended for programmatic key management, meaning code that looks up details of a key that already exists in an organization. It needs an Admin API key to call, it needs the ID of an existing key, and it never returns a key's secret value.

To view or create his own API keys, Kenji opens the API keys page in the Claude Console. The Admin API endpoint becomes relevant later, if someone on his team automates key management.